Support staff at a 3D-printing marketplace get a complaint: the Claude agent ignored a seller's materials sheet. Before anyone debugs prompts, the on-call engineer wants to confirm what was really attached to that run, without trusting the app's own log.

Claude Managed Agents can answer directly. The run is a session and its attachments are resources. The Anthropic Go SDK lists them with the beta call `client.Beta.Sessions.Resources.List`, given the session ID and an empty params struct. The entries come back in `Data`.

```go
listed, err := client.Beta.Sessions.Resources.List(ctx, session.ID, anthropic.BetaSessionResourceListParams{})
if err != nil {
    panic(err)
}
for _, entry := range listed.Data {
    fmt.Println(entry.ID, entry.Type)
}
```

Each printed line gives one resource's ID and its type, which the engineer can compare with the resource IDs that the app recorded.